Leaving `thinking` out of a Messages API request does not switch reasoning off on Claude Haiku 5.5; the model thinks anyway. Requests carried over from Claude Haiku 4.5 with a token budget fail with a 400 error, so this line has to change:

```json
"thinking": { "type": "enabled", "budget_tokens": 8000 }
```

Its replacement has no budget field:

```json
"thinking": { "type": "adaptive" }
```

That mode, also the one used when the parameter is omitted, is called adaptive thinking.